Developers who build Slack apps and users who want an AI tool to work with their Slack workspace are served by the same entry in the claude.com plugin marketplace. Skills support the app development, while interaction with the workspace runs through the Slack MCP server. The entry that offers both is the Slack plugin.